Once a conference ends, its event app has no further use for the schedule PDF that Claude answered attendee questions from. The developer assumed old uploads would clear themselves, yet last spring's schedule is still stored.

Files uploaded through Claude Platform's Files API persist until they are deleted or until their optional expiry. To remove one in the Python SDK, pass its file ID to `client.files.delete(...)`:

```python
import anthropic

client = anthropic.Anthropic()

uploaded = client.files.upload(
    file=("schedule.pdf", open("schedule.pdf", "rb"), "application/pdf"),
)

# ... Messages API requests that reference uploaded.id ...

client.files.delete(uploaded.id)
```

A saved ID string works the same way, as in `client.files.delete("file_011CNha8iCJcU1wXNR6q4V8w")`. Deleting is free, like uploading and listing, and total storage is limited to 1 TB per organization. Use `client.files` with no beta header on SDK 0.124.0 or later. The Files API is not available on Amazon Bedrock or Google Vertex AI.